Whether a project is a custom session product or a Zoom meeting decides if the Video SDK applies. A developer creating their own video UI or session app should not be pointed to the Meeting SDK or handed REST meeting links. A developer working with a Zoom meeting falls outside the Video SDK path. The partner-built Zoom plugin (`anthropics/knowledge-work-plugins`) draws this line in its `zoom-general` skill, which reserves `zoom-video-sdk` for the custom session case alone.